For each building, a home-inspection firm runs roof, wiring and plumbing helpers under one spending cap in a multiagent Claude Managed Agents session. On one job the roof helper went quiet, yet the overall job did not report a spending pause, and the developer suspected a bug.

A budget cap can surface at two levels. The `session.thread_idled` webhook, sent for child (subagent) threads only, fires when a thread waits for input or pauses because the session hit its cap. When the whole session pauses at the cap, a `session.status_idled` webhook also fires, and the stream's `session.status_idle` event carries `stop_reason: budget_reached`.

One exception fits this job. If another thread is waiting on a tool ask, that ask outranks the cap at the session level. A session-level `stop_reason` other than `budget_reached` therefore does not rule out a child thread paused by the cap.